`shared/erp-connectors.md` is a file shared across Claude for Manufacturing, a plugin in the anthropics/claude-plugins-official GitHub repository. It fixes the meaning of a phrase that the plugin's skills use: wherever a skill says "the ERP" (enterprise resource planning system), it means whichever of Oracle NetSuite or Infor M3 is live for the plant. A plant runs one of the two, and the `### Systems` line in the plant's profile names which one.